A help desk at an engineering company hears that plugin tools have stopped working in Claude Desktop. Tomás, who wrote the bootstrap server (the HTTPS endpoint that returns each user's configuration), finds that it sent a malformed `managedMcpServers` list. He wants to predict what every other key would do if it broke the same way.

The bootstrap response schema answers this through each key's `x-whenUnreadable` annotation:

- `{"applies": <value>}` means Claude Desktop applies that value in place of the invalid one.
- `{"unusable": true}` means the app treats the key as set but unusable.
- No annotation means the app treats the key as unset.

His incident matches the second case: an invalid `managedMcpServers` list keeps the tools of plugins' servers blocked. Tomás can look up each key that his server returns in the published JSON Schema and note the annotation beside it.